Planning when Tumblr posts go out involves a difference between regular queue slots and fixed-time scheduling. One skill available for Claude keeps those two apart while laying out a publishing calendar that is achievable, and draft states are preserved. The Claude marketplace listing on claude.com for the plugin "Tumblr Posts Skills - Automations.app" identifies this skill as tumblr-editorial-calendar.